Getting all of a PDF's tables into one Excel file, `extracted_tables.xlsx`, involves skipping empty tables, using each table's first row as column names, concatenating the results and writing them without an index column. The export runs only if at least one table was collected. The `pdf` skill in the research-agent demo of anthropics/claude-agent-sdk-demos calls this recipe "Advanced Table Extraction" and builds it on pdfplumber and pandas.

```python
import pandas as pd

with pdfplumber.open("document.pdf") as pdf:
    all_tables = []
    for page in pdf.pages:
        tables = page.extract_tables()
        for table in tables:
            if table:  # Check if table is not empty
                df = pd.DataFrame(table[1:], columns=table[0])
                all_tables.append(df)

if all_tables:
    combined_df = pd.concat(all_tables, ignore_index=True)
    combined_df.to_excel("extracted_tables.xlsx", index=False)
```